**Release runbook: adding a second cloud for a Claude Opus 4.8 service**

Use this runbook when a service that already calls Claude Opus 4.8 gains another deployment target.

*Step 1: look up the model ID for the new platform.* Claude Opus 4.8 is offered on seven platforms under three strings. The deployment file below is the service's own configuration, in YAML.

```yaml
model_ids:
  claude_api: claude-opus-4-8
  claude_platform_on_aws: claude-opus-4-8
  microsoft_foundry: claude-opus-4-8
  google_cloud_google_managed: claude-opus-4-8
  google_cloud_anthropic_managed: claude-opus-4-8
  amazon_bedrock: anthropic.claude-opus-4-8
  amazon_bedrock_runtime: global.anthropic.claude-opus-4-8
```

The two Google entries stand for Claude Models on Google Cloud (Google managed) and Claude Models on Google Cloud (Anthropic managed).

*Step 2: if the target is on AWS, ask which product it is.* Amazon Bedrock takes the ID that starts with `anthropic.`, and Amazon Bedrock (bedrock-runtime) takes the one that starts with `global.anthropic.`. Claude Platform on AWS has no prefix at all and matches the Claude API.

*Step 3: record the lifecycle dates in the release ticket.* The model came out on May 28, 2026. Its status is "Active (legacy)", so requests are still served, and retirement will come no sooner than May 28, 2027.

*Step 4: confirm that the older model is still the right one to roll out.* Anthropic suggests that developers consider migrating to Claude Opus 5.6, the current Opus model. The base price favors the newer model too. Per million tokens, Claude Opus 5.6 charges $4 for input and $20 for output, while Claude Opus 4.8 charges $5 and $25. Write the reason for staying on Claude Opus 4.8 into the ticket before approving the release.